Setting a huge page size was a cruise line developer's plan for fetching a whole season of cloud conversations with Claude in one call. The Compliance API's remote session list, available to Claude Enterprise organizations, does not allow that: `limit` defaults to 100 and tops out at 500.

The way through is a token loop. Each response has sessions in `data` and a `next_page` token. She sends that token back as `page` and stops when `next_page` is `null`.

```bash
curl --fail-with-body -sS -G \
  "https://api.anthropic.com/v1/compliance/apps/sessions/remote" \
  -H "x-api-key: $ANTHROPIC_COMPLIANCE_ACCESS_KEY" \
  -H "anthropic-version: 2026-10-21" \
  --data-urlencode "limit=500" \
  --data-urlencode "page=page_AAEfMk93cXpYdGxrZXk"
```

Under the default `order_by=created_at`, the most recently created sessions come first, so the start of the season arrives on the last pages. The key needs `read:compliance_user_data`.